The report template of the S&P Global earnings-preview-beta skill, in the anthropics/financial-services repository, loads two scripts from the jsDelivr CDN. The first is Chart.js 4.4.7, as `chart.umd.min.js`, and the second is chartjs-plugin-annotation 3.1.0. Each script tag has an `integrity` attribute holding a sha384 hash and sets `crossorigin="anonymous"`. The Chart.js tag reads:

```html
<script src="https://cdn.jsdelivr.net/npm/chart.js@4.4.7/dist/chart.umd.min.js" integrity="sha384-vsrfeLOOY6KuIYKDlmVH5UiBmgIdB1oEf7p01YgWHuqmOHfZr374+odEv96n9tNC" crossorigin="anonymous"></script>
```